A veterinary-and-human lab software company routes all of its Claude traffic through one workspace, and a developer wants to add a job that reformats blood-test results for named human patients. That workspace already writes encrypted safety records to the company's own bucket, and the company has a Business Associate Agreement (BAA) with Anthropic, so the job looks safe to add.

It isn't. The workspace uses Enterprise Frontier Safeguards (EFS), Anthropic's beta Zero Data Retention offering. EFS is not a HIPAA-eligible service, and the BAA does not cover it. Protected health information (PHI) must never be sent to a workspace that uses EFS, so the patient results stay out.

The access rule is also strict. On Claude Platform, accepting the EFS terms gives access only to organizations that don't process PHI, and holding a BAA with Anthropic doesn't change that.